An HR business partner at a manufacturer is helping roll out Claude Enterprise to finance, sales and legal. She has noticed that a few people in each team are already excited about it and show it to their neighbors unprompted, and she wonders how to make use of that energy.

The Claude Enterprise administrator guide calls these people champions: enthusiastic early adopters who help drive adoption across their teams. It recommends selecting 2–3 champions per department or team, so her three departments need six to nine people.

Champions should receive early access and advanced training. She should also equip them with talking points and demo guidance, and create a champions Slack channel or Teams group where they can support each other. Finally, the guide recommends recognizing and rewarding their contributions to adoption.